Prefixes show which ID belongs where when a workload federates with the Claude API. A value starting with `fdrl_` is the federation rule, `svac_` is the service account, and `wrkspc_` is the workspace. The rule, the service account and your organization ID go into each token exchange, and the workspace joins them if the rule spans more than one workspace. For Workload Identity Federation in the Anthropic Python SDK, they are arguments of `WorkloadIdentityCredentials`:

```python
from anthropic import Anthropic, WorkloadIdentityCredentials, IdentityTokenFile

client = Anthropic(
    credentials=WorkloadIdentityCredentials(
        identity_token_provider=IdentityTokenFile("/var/run/secrets/anthropic.com/token"),
        service_account_id="svac_...",
        federation_rule_id="fdrl_...",
        workspace_id="wrkspc_...",
        organization_id="00000000-0000-0000-0000-000000000000",
    ),
)
```